**Why people, processes and workflows must change with AI**

Three things have to evolve at the same time as a retailer's technology for an AI transformation to happen: its people, its processes and its workflows. Technical solutions cannot drive the transformation by themselves. Anthropic makes this claim in Step 1, "Lay the foundation," of its Enterprise AI Transformation Guide for Retail, where it discusses building a coalition across retail stakeholders.